**Q: Can Tavily in Claude Code save a whole docs site to disk? And can it just list a site's pages?**

Both are possible. The Tavily plugin for Claude Code can crawl an entire website and write it into local markdown files, and semantic content filtering, which filters content by meaning, is available for those crawls. For a list of addresses, the plugin has a separate map skill that discovers all the URLs on a site. The plugin's listing offers a sample prompt for each job: "crawl the docs at docs.example.com and save them locally" for crawling, and "map all the URLs on example.com" for mapping.